The 3D-printing bureau's quoting tool runs on a physical workstation next to the printers, and its developer assumes that Idira identities only help software in a container cluster. The fallback plan is a separate login scheme just for that machine.

No separate scheme is needed. Claude Workload Identity Federation (WIF) with Idira Secure Workload Access (SWA) works anywhere the SWA Agent runs: Kubernetes pods, virtual machines and bare-metal hosts. The condition is that the SWA Agent is running on the workload's own host.

With the agent on the workstation, the quoting tool gets a JWT-SVID, the short-lived token carrying its SPIFFE ID, and trades it through WIF for an Anthropic access token to call the Claude API. Some details differ by environment. In spiffe-helper's `helper.conf`, for example, the agent socket is `/run/swa-agent/api.sock` on VMs and bare metal and `/tmp/swa-agent/public/api.sock` on Kubernetes.